**Anthropic Terraform provider: `paused_reason` on a deployment isn't always an error, correct?**

Correct. On the `anthropic_beta_deployment` resource, which manages a deployment (a configured instance of an agent, bound to what it needs to run autonomously), the `paused_reason` attribute has two read-only nested attributes: `error` and `manual`. The `manual` one is the alternative to `error`. They differ in shape. `paused_reason.error` contains a further `error` attribute describing the failed run's error, whereas the provider's reference page documents no nested fields at all for `paused_reason.manual`. Being read-only, `manual` is not something that you write in the resource block.